**A marketplace move that seems stuck while old plugins keep working**

An administrator moves a plugin marketplace to a new source in Claude Desktop on 3P, yet the move doesn't go through, and the plugins that users installed from the old source go on loading. This is how the app behaves when it has dropped a configuration entry as invalid: it holds the move until the entry is corrected. The place to look is the `allowedPluginMarketplaces` configuration, where the invalid entry needs fixing.